A finance professor reviewing a stock report wants to see how far the estimated value moves when two key inputs change, and where each input came from.

The DCF (discounted cash flow) Analysis section in Anthropic's initiating-coverage skill (equity-research plugin, financial-services repository) is specified to show both. Task 5 (Report Assembly) tells Claude to insert two charts: `task4_charts/chart_28_dcf_sensitivity_heatmap.png`, marked mandatory, and `task4_charts/chart_29_dcf_waterfall.png`.

Two Word tables go with them. DCF Key Assumptions comes from the model's DCF tab, columns A-C, first 20 rows: Assumption, Value, Source. The DCF Sensitivity Matrix comes from the Sensitivity Analysis tab, with WACC (weighted average cost of capital) values as rows and terminal growth rates as columns, showing the valuation at different combinations of the two.